**Q: Claude Pro charges me a few days before payday every month, which is awkward. Is there a setting to move the charge to the 1st?**

There is no direct way to change the billing date of a Claude Pro, Max, or Ultra subscription purchased on the web. A workaround exists: unsubscribe from your current plan, then resubscribe on the date you prefer. Resubscribing establishes a new monthly billing cycle on that date. In your case, you would unsubscribe from Claude Pro and then subscribe again on the 1st.